Removing selected pieces of a conversation and replacing the whole conversation with a summary are two different operations, and on Claude Platform they happen in different places. Targeted removal is done by the API ahead of Claude seeing the prompt; this is server-side context editing, a beta feature. Replacing the entire history with a generated summary inside the SDK is the client-side approach, known as client-side compaction.